A Claude Code deep link (a `claude-cli://` URL) selects a directory, not a Git branch. When the link's `repo` parameter resolves a GitHub `owner/name` slug to a local clone or worktree, Claude Code does not change which branch is checked out there. The session opens in whatever state that directory is currently in.